A team whose tool is only for members of its own Claude Console organization doesn't have to wait for Anthropic's approval before those members sign in with their Claude accounts. Their access also continues while a change to the app is being reviewed. Both behaviors belong to a Sign in with Claude app (a beta feature) whose **Who can link** setting is limited to the organization, and nobody outside the organization can sign in to it.